**Is message.ID the request id?**

*I've been logging `message.ID` from the Anthropic C# SDK and labeling the column "request id". Right property?*

The request id is on a different object. It is the `RequestID` property of the raw HTTP response, which you get by putting `WithRawResponse` after the client. `message.ID` is a property of the `Message` that `Deserialize()` produces from that response. This snippet prints the request id of a Claude API call first and the message's `ID` second:

```csharp
using var response = await client.WithRawResponse.Messages.Create(new MessageCreateParams
{
    Model = "claude-opus-5-6",
    MaxTokens = 1024,
    Messages = [new UserMessageParam { Content = "Ping" }],
});

Console.WriteLine(response.RequestID);

Message message = await response.Deserialize();
Console.WriteLine(message.ID);
```

Fill your request id column from `response.RequestID`.